Claude Platform on AWS is the choice for teams that use Managed Agents on AWS and want mid-conversation system messages, the feature that adds a system instruction after a conversation has started. It marks the feature available in both Managed Agents and the Messages API. In Managed Agents the instruction is sent as a `system.message` event, which applies to that turn and all later turns. Amazon Bedrock (bedrock-runtime) does not cover the agent case: it lists the Messages API alone, and only through InvokeModel.